**We bring our own certificates to the Claude Enterprise MCP tunnel, never created a setup token, and the tunnel client bypasses TLS inspection. A colleague insists we still have to rebuild `tunnel-gateway`. True?**

Not in your case. With the tunnel client exempt from inspection by the TLS-intercepting forward proxy, your own certificates, and no setup token, no image needs the forward proxy's certificate authority (CA). Skip image building and go on to configuring the forward proxy.

Your colleague's rule fits a different install: tunnel client exempt, but with a setup token. That install adds the CA to `tunnel-gateway` alone, the image that runs the setup component, and leaves `tunnel-client` as published. The same applies when the setup component created a running install's CA, even if its token was later revoked.